**I created a message batch through the beta namespace of the Anthropic Python SDK. Which call gives me the individual results? I figured `retrieve` would.**

Results have their own method. Call `client.beta.messages.batches.results(message_batch_id)`, which fetches GET /v1/messages/batches/{message_batch_id}/results:

```python
results = client.beta.messages.batches.results(message_batch_id)
```

The return type is `JSONLDecoder[BetaMessageBatchIndividualResponse]`, a decoder for JSONL (JSON Lines) data whose items are `BetaMessageBatchIndividualResponse` objects. `retrieve(message_batch_id)` calls a different path, GET /v1/messages/batches/{message_batch_id}, and returns the `BetaMessageBatch` object for the batch. Both methods are called on your SDK `client` and take the batch's ID as their argument.